`usage.iterations` holds the usage of model calls that the main counts in a Claude API response leave out. Its entries cover compaction summaries, advisor calls, and attempts made before a server-side fallback. Neither `usage.output_tokens` (the billed output of the response) nor `thinking_tokens` (the part of it spent on reasoning) includes these calls. The entries have no thinking count of their own.